No direct payment goes to the people who host local Claude events under Anthropic's community program, but they pay nothing for the event sponsorship, API credits, swag and resources they receive. Anthropic counts networking and recognition among the benefits, alongside the sponsorship, credits and swag. These terms belong to the Claude Community Ambassadors program.